On her first day with a new tool, a regulatory associate describes a shortfall against a new rule and asks for a draft fix. She hasn't connected any policy documents, and her description never says which policy is affected.

Here the `/policy-redraft` skill, from the regulatory-legal plugin in Anthropic's claude-for-legal repository, directs Claude to halt. When the policy library is empty and the gap doesn't name a specific policy, Claude is to stop and ask: "I need the current policy text to redraft. Paste the text of the affected policy, or point me at the file."

The skill's output is a marked-up version of existing wording, so the current text is required. The associate can continue by pasting the policy or by giving its file location.